A patent-search assistant keeps long conversations manageable with context editing on the Claude API. Its developer compares the context before and after continuing an interrupted reply, expects fresh trimming on the second request, and sees the same edits as before.

That is the defined behavior when Resumable Messages (beta, header `resumption-2026-10-08`) is enabled. A paused turn returns a resumption token whose `type` is `available`, and a request that carries this token repeats the edits that were made earlier:

```json
"resumption": { "type": "enabled", "token": "Er0BCkYIBxgC..." }
```

New edits happen in such a request only after a server tool result, which is the output of a tool that the API runs itself. The assistant therefore can't count on resuming to trigger more editing. If the resumed request produces no server tool result, the earlier edits are the only ones that it applies.